Three bad parts found can mean 480 suspect parts. In one invented case, every part came from a single lot machined on one setup with no tool change in between, and the three defects turned up in a first-article recheck rather than a full inspection. The entire lot therefore stays suspect until it is sampled, which the record expresses as:

```yaml
qty_suspect: 480
scope_basis: lot
```

A `scope_reasoning` field spells out the argument in words. The case is the sample nonconformance report in the NCR contract of the claude-for-manufacturing plugin, kept in the anthropics/claude-plugins-official repository.